`messages` in an Inference hooks tool call frame, the request that lists Claude's tool calls for a Claude Enterprise organization's AI security server, holds only the latest message. That is the `assistant` message Claude just produced: any `text` blocks and one `tool_use` block per listed call, in the order the model produced them. Earlier turns are omitted because the prompt frame sent before that model call carried them. Read the last entry of `messages`, since the protocol may later place earlier messages ahead of it.